**Two identifiers for the same organization**

While mapping Claude chat data into a warehouse, Fatima finds two values that both seem to say which organization a chat belongs to. An older script from a former teammate groups rows by the one that starts with `org_`, and she must pick a key for the new table.

Both values come from the Claude Compliance API's Get chat messages response (`GET /v1/compliance/apps/chats/{claude_chat_id}/messages`):

```json
{
  "organization_id": "org_abc123",
  "organization_uuid": "abcdef01-2345-6789-abcd-ef0123456789"
}
```

The `organization_id` field is deprecated. The response also carries `organization_uuid`, the UUID of the organization that the chat belongs to, and that field has no deprecation mark. Fatima keys her new table on `organization_uuid`. Since a single response holds both values, she can use it to translate the older script's rows from one identifier to the other.